**Q: What records does the legal-clinic plugin keep?**

Three kinds, according to the orientation in the cold-start-interview skill, the setup interview for this plugin in Anthropic's claude-for-legal repository. The first is the clinic profile, which holds the practice areas, the supervision model and the house templates. The second is a set of per-case files covering intake, deadlines, the comms log and handoff memos. The third is a supervisor review queue. The skill tells Claude to explain this list to the supervising attorney in its own voice once the attorney has chosen between the quick and full setup.